A person with two logins at one bank, say a personal login plus a joint or business one, can link each of them to Claude in Personal Finance (a US-only beta on Pro, Max, and Ultra). On the second link Claude notes that the bank is already linked, and the option to choose is "Keep both." Totals deserve a check afterward: an account visible through both logins may be double counted if the bank presents it differently under each, whereas identical presentation gets it counted a single time.